**Q: Can't I just tell everyone to set Web search and Web fetch to Blocked in Claude Desktop? That cuts off web access without touching our config.**

That won't enforce anything. In Claude Desktop on third-party (3P), a user's setting for a web tool is a preference that the user can change back at any time. **Blocked** also removes only that tool: shell commands and browser tools still reach whatever your configuration allows.

To enforce a restriction for everyone, remove the tools as an administrator through `disabledBuiltinTools`:

```json
["WebSearch", "WebFetch"]
```

The `"WebFetch"` entry doesn't remove Web Fetch while you route it through your own MCP server.